Developers on a backend team often step away for twenty minutes between requests, and their administrator wants cached context to last through those breaks. The team uses Claude Code through the Claude apps gateway, a self-hosted service that relays requests to upstream model providers.

Standard prompt caching already works there: the gateway forwards `cache_control` breakpoints to every upstream. By default, the Claude Code CLI uses the 5-minute cache TTL (time to live) on gateway sessions.

The 1-hour TTL is available as an opt-in, and the administrator requests it by setting it in a gateway policy. A check has to come first. The 1-hour TTL should be set only if the upstreams offer it for every model the gateway serves, because a request fails if an upstream rejects the TTL.